The `brief-section-drafter` skill, from the litigation-legal plugin in Anthropic's claude-for-legal repository, begins by telling Claude to load a configuration file that holds the case theory and the house style:

```
~/.claude/plugins/config/claude-for-legal/litigation-legal/CLAUDE.md
```

Claude is then to draft in the house format, tone and citation style while staying consistent with the theory. The required output is a draft brief section that flags every place where a fact or a cite needs verification.